Kwame leads a small engineering team and is drafting a review checklist for pull requests that touch the company's Zoom integration. He wants a few short rules on how developers should ask Zoom for permissions.

Zoom calls these permissions scopes, and the partner-built Zoom plugin in Anthropic's knowledge-work-plugins repository has an OAuth scopes-architecture guide that lists three best practices for them:

1. Request the minimum scopes needed, for example `meeting:read user:read`.
2. Use granular scopes for specific operations. Granular scopes are the newer, narrower type; `meeting:write:meeting:admin` covers only creating and updating meetings.
3. Document required scopes in code, in a comment on the function that needs them.

The first two follow the guide's principle of least privilege, and the third records in the code which scope each function depends on.